**Our handler throws if a `memory_store.created` event has no matching row in our provisioning table. Reasonable invariant for Managed Agents?**

That invariant is too strict. The `memory_store.created` webhook has two origins: you created a memory store, or an Anthropic-operated process cloned one of your existing stores. In the second case your provisioning code never ran, so the table has no row, and the event is still legitimate.

Handle the unmatched case explicitly. Fetch the memory store named in the event, record it as one that your code did not create, and return a 2xx status to acknowledge the delivery. Throwing only makes the delivery fail, and a failed event gets up to three attempts before it is dropped with no signal.